A language school collects tuition before term from some students, bills corporate clients after lessons, and each month delivers classes that were paid for earlier. Its bookkeeper, Anneke, wants one clear posting for each case. The journal-entry-prep skill in Anthropic's Finance & Accounting plugin recognizes revenue based on performance obligations and delivery, and it gives three typical entries. To defer revenue received in advance, Anneke debits cash or accounts receivable and credits deferred revenue. To recognize revenue with a new receivable, as with the corporate clients, she debits accounts receivable and credits revenue. To recognize previously deferred revenue once the prepaid classes are delivered, she debits deferred revenue and credits revenue. The skill assists with these workflows without providing financial advice, and it says qualified financial professionals should review entries before they are posted.